# Design note: track Claude model lifecycle by platform as well as model

**Problem.** A service that reaches Claude through several platforms can't store one retirement date per model. Retirement is the point at which requests to a model fail, and it can differ between platforms.

**Decision.** Each lifecycle record is keyed by model and platform.

**Rationale.** Platforms fall into two groups. Anthropic operates the Claude API, Claude Platform on AWS, Claude Models on Google Cloud (Anthropic managed), and Microsoft Foundry. Partners operate Amazon Bedrock and Claude Models on Google Cloud (Google managed), and they set their own dates.

Claude Opus 4.5 illustrates the split. January 22, 2027 is its retirement date on the Claude API, on Claude Platform on AWS, and on Claude Models on Google Cloud (Anthropic managed). Microsoft Foundry has a separate rule by Azure subscription. Records for the partner-operated platforms must come from their own model tables. The cloud vendor alone is an insufficient key, because AWS and Google Cloud each appear in both groups.

Status varies along with dates. Claude Sonnet 4.5 has been retired on Anthropic-operated platforms since November 30, 2026, yet Amazon Bedrock (`bedrock-runtime`) offers it as a deprecated model, one that works but is no longer recommended. A single status field would be wrong for one of those places.

**Replacement field.** A record needs room for a preferred target and a conditional alternative. For Claude Opus 4.5, the preferred target is Claude Opus 5.6 (`claude-opus-5-6`). The alternative, Claude Opus 5.5 (`claude-opus-5-5`), applies when an organization is unable to meet the data retention requirement that Claude Opus 5.6 carries.